**Code review: an allow rule for `.claude/` in Claude Code settings**

The change under review adds this to `.claude/settings.json`, with the description "stop Claude Code prompting when it edits files in `.claude/`":

```json
{
  "permissions": {
    "allow": ["Edit(.claude/**)"]
  }
}
```

**Comment 1: the rule does not remove the prompt.** `.claude` is a protected path, one of the locations that hold repository state or Claude's own configuration. Claude Code runs its safety check for these paths before it evaluates allow rules from settings, so `permissions.allow` entries cannot pre-approve the write. Moving the entry to `~/.claude/settings.json` gives the same result: the permission mode still determines the outcome.

**Comment 2: the prompt can offer a session-scoped alternative.** In permission modes that prompt, such as `default` and `acceptEdits`, a write to the project's folder can offer **Yes, and allow Claude to edit files in this project's .claude folder for this session**. A write to `~/.claude/` can offer **Yes, and allow Claude to edit files in its ~/.claude folder for this session**.

**Comment 3: check whether the files you care about are already exempt.** The protection of `.claude` has exceptions, such as:

- Claude's own git worktrees under `.claude/worktrees/`
- the current session's own plan files in `~/.claude/plans/`, or in the `plansDirectory` you set
- a background session's own scratch directory, `~/.claude/jobs/<id>/tmp/`
- Markdown files in the project's auto memory directory, such as `~/.claude/projects/<project>/memory/`
- Markdown files in a subagent memory directory, such as `.claude/agent-memory/`

The two memory exceptions hold only in a session started without `--restricted`.

**Verdict:** changes requested, because the rule does not do what its description says.